Before letting an agent work on bugs in her company's code, Lena has three questions. Where do the secrets live? What can the agent's workspace connect to? Can one runaway job spend without limit?

The Managed Agents: Sentry Autofix quickstart in Anthropic's claude-quickstarts repository, which fixes a production error by pull request using Claude Managed Agents and the Sentry MCP server, has an answer for each. Credentials stay in a vault outside the sandbox, the contained environment in which the agent works. The sandbox has no route to the open internet. Each session has a hard spend cap.

If those terms satisfy her, setup runs in Claude Code with Sentry's Agent Plugin.